Capturing an image of the screen through the Claude Messages API computer toolset is the job of the action named `screenshot`, which is described by `ComputerScreenshotToolUseBlock` with `ComputerScreenshotInput` as its input. Overriding config is handled by a separate object per action. For scrolling (`scroll`) that object is `ComputerScrollConfig`, and for taking a screenshot it is `ComputerScreenshotConfig`.